The parent organization owner at a chain of music schools is away for two weeks. A developer needs a credential that reads groups across all the schools' organizations, and the only person available holds the parent organization admin role. The chain is enrolled in Centralized Management and includes a Claude Enterprise organization.

The admin can do it, provided the key stays narrow. Cross-organization keys are created and deleted on the API keys page of admin.claude.com, under **Identity and access**, and the role required follows from the key's scopes:

| Scopes on the key | Role needed |
| --- | --- |
| Compliance API scopes | Parent organization owner |
| Group scopes only | Parent organization owner or admin |

A key limited to group scopes is therefore within the admin's reach today. If the developer adds Compliance API scopes to the request, the key has to wait until the parent organization owner returns.